**When I debug with Claude I'm forever copying stack traces out of production and pasting them into the chat. My understanding is that the Sazabi connector can bring that material in for me. Is that correct?**

That's correct. The Claude connector for Sazabi, an AI-native observability and security platform, can pull production context into a coding session. The purpose, as Sazabi's Claude marketplace listing puts it, is so that Claude "can fix bugs with the real errors and stack traces in hand." A stack trace is the record of the calls a program was making when an error occurred. With the connector, Claude works on the fix from the errors that actually happened in production.